A recipe-planning assistant on Claude Managed Agents keeps a local cache of what the agent remembers about each household. When a household's whole collection of memories is removed, the cache cleaner waits for one notification per entry, and stale rows pile up.

Those per-entry notifications never come. The webhook `memory_store.deleted` fires when a memory store is deleted, including a store that was already archived. The deletion cascades to the store's memories and memory versions without per-memory events, so this single event is the signal.

On receiving `memory_store.deleted`, the cleaner should drop every cached row that belongs to that store. No object is left to fetch, so the event is final. Individual memories and versions emit no webhooks at any time, and there is no `memory_store.updated`; tracking per-memory changes requires polling the memory-versions endpoints.